# Lab exercise: let Claude read a calendar through one Python function

**Goal:** give `claude-opus-5-6` a schedule-lookup tool without writing a JSON schema or a loop. The lab uses the Anthropic Python SDK's tool runner, which belongs to the beta messages client. The runner repeats the cycle of calling the API, inspecting `stop_reason`, executing the requested tools and appending their results until Claude is finished.

**Step 1. Write the function.** Import `beta_tool` and apply it as a decorator. It makes an ordinary function runnable as a tool and builds the input schema from the signature.

```python
import json

import anthropic
from anthropic import beta_tool

client = anthropic.Anthropic()


@beta_tool
def list_calendar_events(date: str) -> str:
    """List all calendar events on a given date.

    Args:
        date: Date in YYYY-MM-DD format.
    """
    return json.dumps(
        {"events": [{"title": "Existing meeting", "start": "14:00", "end": "15:00"}]}
    )
```

Notice the return type. The function serializes its data with `json.dumps(...)` and hands back a string.

**Step 2. Start the runner.** Supply `model`, `max_tokens`, `tools` and `messages`. The `tools` list contains the decorated function object, not a schema dictionary.

```python
final_message = client.beta.messages.tool_runner(
    model="claude-opus-5-6",
    max_tokens=1024,
    tools=[list_calendar_events],
    messages=[
        {"role": "user", "content": "What do I have on Monday, March 30, 2026?"}
    ],
).until_done()
```

`.until_done()` gives back the last message after the loop has completed.

**Step 3. Print the answer.** That message holds a `content` list of blocks, so filter for text:

```python
for block in final_message.content:
    if block.type == "text":
        print(block.text)
```

**Check your understanding:** point to the place where the tool's schema is defined. It comes from the signature `date: str`, directly above the implementation.